# Sweep, Audit and Export Compared

Three flags of the `/corporate-legal:entity-compliance` command, from the corporate-legal plugin in Anthropic's claude-for-legal repository, work on the same compliance tracker, a YAML file of entities and their filing requirements. They serve different purposes.

| Flag | Purpose | Coverage | Result |
|---|---|---|---|
| `--sweep` | Bulk status sweep | Entities with `unknown` or `overdue` status | Tracker updates and a completion summary |
| `--audit` | Health audit (Mode 4) | Filing compliance, entity health, and gaps in good standing, foreign qualification and intercompany agreements | A report ending in prioritized recommended actions |
| `--export` | Flat export for sharing | With `--format table`, only the next 90 days of filings | CSV by default, or a markdown table |

The sweep is a conversation. It takes one entity at a time and asks whether the filing has been made and, if it has, on what date and for what fee. The tracker is updated after each confirmation.

An audit is wider than a check of filing status. It counts overdue and unknown items among its findings and points the user to `--sweep` to confirm the unknown ones, so the two flags are linked.

Export faces outward, toward finance, legal ops or an outside registered agent. The markdown table is suited to a report or a Slack message.

```
/corporate-legal:entity-compliance --export [--format csv|table]
```

One caution applies to the due dates behind all three. The skill's filing deadline reference table may not reflect current requirements and is not legal advice, and the skill says to confirm all deadlines before relying on them.